The owner of a pizza restaurant reaches her regulars by text message. She wants to look back at earlier texts and get help wording a new one about a weekend menu.

Her messages run through Brevo, and the Brevo plugin for Claude includes three tools for SMS (text message) campaigns:

- `sms_campaigns_get_sms_campaigns`
- `sms_campaigns_get_sms_campaign`
- `sms_campaigns_create_sms_campaign`

The first two names differ only in the final letter, one plural and one singular, and both are "get" tools. The third is the "create" tool. According to the plugin's Claude marketplace listing, Claude can draft SMS campaigns, and they are saved directly to the user's Brevo account for review before sending. The owner connects Brevo to Claude, describes the weekend menu, asks for a draft, and reads it in Brevo before it goes to customers.